The DeepL plugin for Claude, a translation plugin in the Claude marketplace, makes use of an organization's own language settings. Its listing states that the organization's glossaries, style rules, and custom instructions are applied automatically. The result, by the listing's account, is that terminology and brand voice stay consistent in every language.